# Troubleshooting entry: confident but outdated answers with no search call

**What you see.** A chat assistant on Claude Fable 5.1 has a search tool. A user asks about a recently updated build tool, the model answers immediately, the transcript shows no tool call, and the details are stale.

**First check.** Look at the effort level for that turn. At `low` effort, Claude Fable 5.1 calls search or retrieval tools less readily than Claude Fable 5 and leans more on memory.

**Fix A: raise effort where it matters.** Effort can be changed mid-conversation. In some cases the simplest remedy is to raise it for the affected turns and leave the rest of the conversation at `low`.

**Fix B: add a verification nudge.** In other cases a system prompt addition helps. It tells the model that recognizing a name is different from knowing its current state:

```text
When a query centers on a name you do not confidently recognize, or recognize from a fast-moving area like AI models and developer tools where the landscape shifts within months, the name itself is the thing to verify: search before answering, and include the name as the user wrote it in at least one query alongside any reformulations. This holds even when you have some background on it — partial background is exactly what makes an out-of-date answer sound authoritative, so familiarity is not a reason to skip the search.
```

Reformulated queries remain fine, provided one query carries the user's own spelling of the name.

**Avoid overcorrecting.** Jumping to the top levels brings a separate cost. For requests with long deliverables, `high` is the recommended starting point on Claude Fable 5.1, and `xhigh` or `max` should be used only where you have measured a quality gain.